**What forms can the networking parameters take on a Managed Agents vault credential?**

Two forms exist, one unrestricted and one limited. The beta Claude API for vaults defines `BetaManagedAgentsCredentialNetworkingParams` as a union type, which means a value of this type is one or the other of two member types:

```
BetaManagedAgentsCredentialNetworkingParams =
  BetaManagedAgentsUnrestrictedCredentialNetworkingParams
  or BetaManagedAgentsLimitedCredentialNetworkingParams
```

The first member is `BetaManagedAgentsUnrestrictedCredentialNetworkingParams`, and the second is `BetaManagedAgentsLimitedCredentialNetworkingParams`. Their names differ only in the words `Unrestricted` and `Limited`. Wherever the API asks for the networking parameters of a credential under this type, you supply a value in one of those two shapes.